# Worked example: tracing one account through the Zoom plugin's sample code

The partner-built Zoom plugin in Anthropic's knowledge-work-plugins repository includes a Marketplace Publishing & ISV Guide for apps that serve many Zoom accounts. Suppose a test account's info reports `data_residency_region` as `AU`.

**Storage.** The guide's code looks the value up in a map:

```javascript
const regionMap = {
  'US': 'us-east-1',
  'EU': 'eu-west-1',
  'AU': 'ap-southeast-2',
  'IN': 'ap-south-1'
};

return regionMap[accountInfo.data_residency_region] || 'us-east-1';
```

`AU` resolves to `ap-southeast-2`, so the data is written through a storage client for that region. An unlisted value would resolve to `us-east-1`.

**Request limits.** Calls to the app's `/api/` routes pass through a limiter built on `express-rate-limit` and `rate-limit-redis`:

```javascript
const apiLimiter = rateLimit({
  store: new RedisStore({
    client: redisClient,
    prefix: 'rl:'
  }),
  windowMs: 60 * 1000, // 1 minute
  max: 100, // 100 requests per minute per customer
  keyGenerator: (req) => {
    // Rate limit per customer account
    return req.headers['x-account-id'] || req.ip;
  }
});

app.use('/api/', apiLimiter);
```

Requests sent with this account's `x-account-id` header share an allowance of 100 per minute; requests without the header are counted by IP address.

**OAuth check.** Before submission, the developer generates the auth URL, completes OAuth manually in a browser, verifies token storage, calls `getUsers()` on a `ZoomAPIClient` (the guide's per-account API class) for the test account, and simulates a `meeting.started` webhook.

**Publishing.** Building and thorough testing make up development, the first of the guide's six publishing steps. Submission in the Marketplace portal, the review period, addressing feedback, approval (the app goes live) and maintenance (monitor, update, support) follow.